**Do I have to answer async tool calls in the order they came in? I'm also seeing a 400 on one of my custom tool results.**

Order is mostly free. With async tools in Claude Managed Agents (beta, header `managed-agents-2026-04-01`), where the agent keeps working while calls are open, you can send results and confirmations in whatever order suits you, and you can send them while the session is still `running`.

One exception may explain your error. A custom tool call that needs confirmation has to receive its `user.tool_confirmation` first and its `user.custom_tool_result` second. A result sent ahead of the confirmation gets a 400. Look at whether the failing call's `agent.custom_tool_use` event had `evaluated_permission` set to `ask`, and if it did, confirm the call before returning the result.